**Claude Fable and Claude Mythos: the Foundry route**

Claude Fable and Claude Mythos, each in versions 5.2, 5.1, and 5, support adaptive thinking on Microsoft Foundry through the Messages API on the option hosted on Anthropic. With adaptive thinking, Claude determines whether a request calls for reasoning and how long to spend. It is requested like this:

```json
{"thinking": {"type": "adaptive"}}
```

Microsoft Foundry (hosted on Azure) lists no model from either family for the feature.